**Q: Planning a quarterly tidy-up of our Claude Enterprise plugin inventory. Can I skip ex-employees whose accounts were already deleted?**

Don't skip them. Removing a member from the organization leaves their plugins in place, listed in the inventory under that member's `user_id`. Deleting the account isn't a dependable cleanup either, because those plugins can stay in the inventory afterward.

The Plugins API still reaches them. Use the `owner_user_id` filter with the departed member's ID to find their plugins, review the details and files, and then remove what you don't want. One limit applies to the removal step: a member-owned plugin can be deleted through the API only if its marketplace's source is `manual` (uploaded plugins), not when it is synchronized from Git.